A department administrator knows that the details of her company's tooling are scattered: some in chat threads, some in onboarding guides, some in old emails. Before having a plugin tailored in Cowork, she asks where Claude will look.

The cowork-plugin-customizer skill in Anthropic's knowledge-work-plugins repository names three kinds of company-internal knowledge MCPs (connections to the organization's own systems) to search during Phase 1 of its workflow, along with what each tends to hold:

1. **Chat/Slack MCPs** for tool mentions, integrations and workflow discussions.
2. **Document MCPs** for onboarding docs, tool guides and setup instructions.
3. **Email MCPs** for license notifications, admin emails and setup invitations.

Her three scattered locations match that list. An onboarding guide falls under documents, and a setup invitation falls under email. Claude is told to record everything it finds for Phase 3, when the todo items are completed.